A site reliability engineer began a conversation in a Claude Desktop SSH session, and now she is logged in to the remote machine from a plain terminal and wants to pick the work up there. She doesn't know whether the earlier Claude Code process has ended.

Running `claude --resume` for that conversation while its Claude Code process is still running is a mistake, because both processes then write to the same conversation. Since she isn't sure, she adds the `--fork-session` flag, which continues in a copy of the conversation:

```bash
claude --resume --fork-session
```

The flag separates the conversations only. Both processes still work on the same files on the remote machine. Another route for a task that stopped while she was away is to open its session in Claude Desktop and select **Try again** or send a message.